Underscores appear in Claude Admin API REST paths such as `/v1/organizations/api_keys` and `/v1/organizations/rate_limits`, and the Python SDK keeps them in its accessors. TypeScript drops them and capitalizes the second word. A TypeScript developer who wants an Anthropic organization's API keys, rate limits, service accounts or external encryption keys therefore writes these names after `client.beta.organization` (SDK releases from August 26, 2026 on):

| Python | TypeScript |
| --- | --- |
| `api_keys` | `apiKeys` |
| `rate_limits` | `rateLimits` |
| `service_accounts` | `serviceAccounts` |
| `external_keys` | `externalKeys` |